Any StockPilot notification that is escalated past the default `ops` channel is supposed to state which threshold was crossed, and one added line is the prescribed form. If Claude alerts Finance because one supplier's open purchase order balance would exceed $100k, that line names the $100k threshold. The instruction appears directly below the routing table in the notify-templates skill, in the anthropics/cwc-workshops repository.